`DOC_TEST_MODE` should stay unset for anyone running Anthropic's Python orchestration mode example, which fans Claude API work out to parallel subagents. When the variable is set, both loops are capped at one turn and the subtask queue at 2, so the full orchestration never runs. Its only purpose is to let the automated docs harness verify that the file compiles and completes quickly.

```python
DOC_TEST_MODE = bool(os.environ.get("DOC_TEST_MODE"))
MAX_TOTAL_SUBTASKS = 2 if DOC_TEST_MODE else 200
MAX_SUBAGENT_TURNS = 1 if DOC_TEST_MODE else 15
MAX_MAIN_TURNS = 1 if DOC_TEST_MODE else 30
```